**Q: I assumed the merged Chat and Cowork setup stays off until an admin switches it on. We aren't ready for it, so I can just ignore it, right?**

No, ignoring it has the opposite effect. For Claude Enterprise organizations, the unified Claude experience (the setting called Chat and Cowork unified) turns on by default if admins take no action. The switch happens on the date given in your organization's general availability email, so check that message for your deadline. To opt out for now, go to Organization settings > Capabilities and select Keep disabled. Organizations using zero data retention for Claude Code, the HIPAA-ready configuration, or customer-managed encryption keys are an exception: it isn't available to them yet, and they stay on their current configuration.